On a self-managed GitLab instance, typing a plain number such as `123` or a branch name after `/code-review --comment` doesn't identify a merge request. Claude Code accepts those short forms as merge requests only for checkouts whose origin is on `gitlab.com`. To have review findings posted to the merge request on your own instance, give its URL or write the number with an exclamation mark, as in `!123`. Both forms also work on `gitlab.com`, and posting to GitLab needs Claude Code v2.1.257 or later.